An administrator who gets per-user Claude Code numbers from a spend report CSV, views spend in the org analytics spend report, and caps it with spend limits in admin settings is working with the controls of one particular setup. On the Enterprise plan, the Enterprise Analytics API also supplies per-user data. That setup is Claude for Teams or Enterprise.